# Decision guide: which Anthropic workspace should a Managed Agents webhook use?

A webhook endpoint for Claude Managed Agents is registered in the Console under one Anthropic workspace. The setup guide of the Linear quickstart in `anthropics/claude-quickstarts` gives the rules that shape the choice.

**The constraint that always applies.** The endpoint hears only about sessions in its own workspace, so it must be registered where your credentials live. Registering it in workspace B while your credentials belong to workspace A produces no deliveries and no warning. The Webhooks page has a workspace picker; set it to the value in your API key's Workspace column, or to the workspace that `ant auth login` signed you into.

**If the workspace is shared.** Every `session.status_idled` event in it hits your endpoint, whether the session came from your bridge, another agent, a script or a teammate. The handler must then do three things:

- Call `sessions.retrieve(id)` and check for your own `metadata` keys (in the Linear bridge, `linear_session_id` and `linear_org_id`).
- Return 204 for anything that is not yours.
- Catch 404 and 403 from `sessions.retrieve`, and only those. They occur because sessions created under other API keys in the workspace are unreadable with yours. A 429 or 5xx is a real failure that should be retried.

**If this is production.** The guide suggests considering a dedicated Anthropic workspace, so that there are no unrelated sessions to discard.

**Either way, narrow the subscription.** Choose only the event types you need, `session.status_idled` and `session.status_terminated`, rather than "All events".